**`autoMode.classifyAllShell` set to `true`**

`autoMode.classifyAllShell`, when `true`, turns off the Bash and PowerShell rules in `permissions.allow` while Claude Code's auto mode classifier reviews commands. A command that Claude runs then can't skip the classifier by matching one of those rules. The key goes in user or managed settings, requires Claude Code v2.1.193 or later, and works differently in a Code Mode session.

```json
{
  "autoMode": {
    "classifyAllShell": true
  }
}
```